A backend developer wants her order endpoint to respond without waiting for a risk check to finish. The illustrative microservice code in Anthropic's Code Modernization Playbook does this with asynchronous, event-driven communication.

`OrderService` is a REST controller whose `createOrder` method carries `@CircuitBreaker(name = "order-creation")`. It builds the order with `.status(OrderStatus.PENDING_RISK_CHECK)`, then saves it, publishes an event and returns an accepted response:

```java
order = orderRepository.save(order);

// Asynchronous event-driven communication
eventPublisher.publish(new OrderCreatedEvent(order));

return ResponseEntity.accepted().body(OrderResponse.from(order));
```

A separate `RiskService`, with its own data store, handles the event:

```java
@EventListener
@Async
public void handleOrderCreated(OrderCreatedEvent event) {
  // Independent risk calculation with its own data store
  RiskAssessment assessment = performRiskAssessment(event.getOrder());

  if (assessment.isApproved()) {
    publishEvent(new RiskApprovedEvent(event.getOrderId(), assessment));
  } else {
    publishEvent(new RiskRejectedEvent(event.getOrderId(), assessment));
  }
}
```

The order service stays focused solely on order management, and the verdict arrives as a `RiskApprovedEvent` or a `RiskRejectedEvent`.